**Claude Desktop at launch: what applies before the console's configuration downloads**

Claude Desktop, on a device that uses the Enterprise Admin Console's configuration, applies what it kept of the last download while it waits to download the configuration at launch. It doesn't apply the managed profile's values during that time. From Claude Desktop 7.37095.0, what the device keeps includes the console's **Block auto-updates** switch, if that switch was turned on. If it was off, nothing from the console blocks updates before the app downloads the configuration.